The advisor tool on Claude Platform lets an executor model, the one doing the task, consult a second model, but adding it does not guarantee it gets called. Anthropic gave Claude Haiku 5.5 and Claude Sonnet 5.5 a Claude Opus 5.5 advisor on GPQA Diamond (198 questions) without a prompt asking for consultations. Neither executor called the advisor on any question. The pairings scored 0.5 points (Claude Haiku 5.5) and 1.0 points (Claude Sonnet 5.5) above the executor alone, both within run-to-run noise.